An auction house's cataloguing agent is two hours into describing an estate sale when the developer decides that its image-service key should no longer be filled into request bodies. He hesitates: must he resend every setting and restart the run?

Neither is needed on Claude Managed Agents. The key is an `environment_variable` vault credential, and its `injection_location` says where the sandbox's placeholder is replaced with the real secret. On update, the fields merge individually. `POST` the credential with:

```json
{ "injection_location": { "body": false } }
```

Body substitution turns off and `header` keeps its current value. This differs from creation, where a field omitted from the object defaults to `false`. The running session picks up the change on its next operation. One check comes first: `header` must be enabled, because an update that would disable both locations returns 400.